**Q: We call the Claude API from Java with plain HTTP requests. I figured linking API spans to our OpenTelemetry traces needs the Anthropic SDK. Are we stuck?**

You can link them without the SDK. For raw HTTP or another client, inject the active span's trace context into the request headers yourself, using the W3C trace context propagator:

```java
W3CTraceContextPropagator.getInstance().inject(Context.current(), requestBuilder, HttpRequest.Builder::header)
```

`Context.current()` supplies the context holding the active span. `requestBuilder` is the `HttpRequest.Builder` for your Claude API request, and `HttpRequest.Builder::header` is the method the propagator uses to write the headers. Run the injection while your own span is current, so the headers carry that span's trace context and the API spans connect to your trace.